**Writing a dollar amount in a Claude Code skill's command body**

Skill authors sometimes need a real dollar sign followed by a number, such as a price of $20, inside a command body. Claude Code gained a way to write this in release 2.1.163 (June 4, 2026): put a backslash ahead of the dollar sign. The resulting escape syntax is `\$`.

```
Keep the total under \$20.
```